A warning on every request is normal for the proxy in a Docker Compose install of a Claude Enterprise MCP tunnel, as long as the logged `peer_addr` belongs to the `tunnel-client` container. The same line in a Helm install reveals a connection to the proxy from a source other than the tunnel client in that pod. There, confirm two things: `networkPolicy.ingress.enabled` is set to `true`, and NetworkPolicy is enforced by the cluster's network plugin. The warning's text is `connection from a non-loopback address`.